For a user to share their own screen with a session, a Zoom Video SDK for Web app needs one call to begin and one to finish. Sharing begins when a canvas is passed to `stream.startShareScreen`, and it finishes with `stream.stopShareScreen`. These cover the sending side only; viewing a share uses different methods, driven by the `active-share-change` event. The `stream` object is fetched after joining.

```javascript
await client.join(topic, signature, userName, password);
const stream = client.getMediaStream();
await stream.startShareScreen(canvas);
await stream.stopShareScreen();
```